**Q: I keep seeing the name "Clio" come up around Anthropic. Is it a Claude model, or something else?**

Clio is an Anthropic system for aggregated, privacy-preserving data analysis. Anthropic uses it to understand important trends and behaviors in how its products are used, without compromising individual privacy or customer confidentiality. When Clio runs for research or for aggregate analysis of product usage, it automatically anonymizes and aggregates information, so what comes out is general patterns and trends. Anthropic also operates a different, safety-focused version of Clio to improve its safety systems. Results from that version can be linked back to individual accounts, and only a small number of authorized staff can view them.